**Where exactly does `defer_loading` go for `browser_toolset_20260801`? Top level of the entry, like my custom tools?**

Not at the top level: the Claude API rejects a request that sets `defer_loading` on the toolset entry itself. The browser use toolset groups several member tools, and the flag is set per member, inside the entry's `configs` object. The computer use toolset, `computer_toolset_20260801`, follows the same rule.

A second constraint applies as well. Across all enabled members of the toolset, `defer_loading` has to resolve to one value, so either each enabled member is deferred until tool search finds the toolset or none is. Mixed values aren't allowed because a toolset defers and expands as a unit.